**Q: Same tools, same system prompt, same messages, different Claude model on turn 8. Cache carries over?**

No. Prompt caches on the Claude API are scoped to a model, so an entry written by one model isn't available to another. If a conversation starts on Claude Opus 5.6 and moves to Claude Sonnet 5.6 at turn 8, the entire cache is invalidated, even though `tools`, `system` and `messages` are byte-for-byte what they were.

The effect is as total as changing the tool list mid-conversation. To keep reading the cached history as a conversation grows, stay on one model for its whole length.